A developer whose AI security server already handles Inference hooks prompt frames (the conversation transcript sent before a model call) needs no second URL or different signature check to review Claude's tool calls. Those arrive at the existing endpoint with matching headers, signature, and top-level fields. To relate such a request to its prompt frame, compare `session_id`, which matches when it is set; `request_id` is a separate opaque value on each. The request built this way is the tool call frame. Inference hooks are limited to Claude Enterprise organizations.